The first leg of a long city-history book chapter stopped cleanly at its output limit, and the publishing tool sent a follow-up carrying the token it had been handed. That follow-up stream then died on a network error. The developer is unsure whether the token is now useless and the chapter must start over.

This case is covered by Resumable Messages, a beta feature of the Claude Messages API. A resumption token is the value that can appear in a stream's `message_delta` event when a request with the feature enabled reaches `max_tokens` or the server timeout. If a stream fails on a request that sent such a token, the recovery is to repeat that request with the same token.

In practice, the tool should hold on to both the follow-up request and its token until the stream completes, so that a retry can send the identical pair.